The head brewer at a craft brewery corrects a fermentation temperature in a shared batch log through the Console. A few seconds earlier, the brewery's scheduling agent had changed that same file, and the developer needs to know whose edit survives.

The agent runs on Claude Managed Agents (beta) with a self-hosted sandbox, and the log lives in a memory store, a set of files that Anthropic stores and the SDK's `EnvironmentWorker` syncs to local disk. When a file has changed both locally and remotely since the last sync, the conflict resolves in favor of the store. At the next sync the worker keeps the brewer's version, overwrites the agent's local file with it, and logs a warning. To find these collisions, the developer should watch the worker's logs for that warning.